A policy owner has just narrowed what a kind of agent may reach and asks what happens to sandboxes that already exist. In openshell-policy (anthropics/claude-quickstarts), whenever a sandbox is reused or restarted, `verify-sandbox` proves its current policy against base plus the ceiling, the agent's maximum network access, as it is now.

The proof leads to replacement from a freshly proved starting policy only on `exceeds_boundary`, which `verify-sandbox` reports with its own exit code, 4. When there is no answer, no worker runs and the sandbox is kept. That covers an untrusted ceiling, a prover result of `unsupported`, `inconclusive`, `invalid_input` or `error`, and a failure of agentpolicy itself.

A sandbox is also replaced before any proof if it was made for another profile or agent, or has lost the base rules because a stop locked it down.